**Q: After I added a group filter to my Claude activity summaries request, the seat counts and adoption rates all came back null. Bug?**

That is expected behavior. When you call Get Activity Summaries (`GET /v1/organizations/analytics/summaries`) with `filter[]=rbac_group_id:{id}`, the Claude API scopes the whole day series to members of the matching RBAC (role-based access control) group or groups. It re-aggregates the numbers from member-level activity.

Seat and invite fields are organization-wide figures, so they are null on these scoped rows. The adoption rates derived from those fields are null as well. To read seats, invites and adoption rates, send the request without the filter. Either form of the call needs a Claude Enterprise plan and an API key with the `read:analytics` scope.